Kenji asks Claude Code to run his game's asset build in the background while they keep editing. The build usually takes about fifty minutes, but it stops at the half-hour mark, and Claude reports that it was stopped.

That is the time limit on background commands. Claude Code 2.1.285, released September 29, 2026, changed background Bash and PowerShell commands to stop once a limit is reached. The limit is the command's `timeout` when it runs with `run_in_background`. The default is 30 minutes and the maximum is 2 hours, and Claude is notified when a command is stopped.

Kenji should ask Claude to start the build in the background with a longer `timeout`, for instance one hour. A job that needs more than 2 hours exceeds the maximum, so raising the `timeout` cannot cover it.